**Q: What JSON do I need to put in the body to activate External Storage with curl and my Claude API key?**

None. Activate External Storage, a beta method of the Claude API that verifies a pending bucket and makes it available, is called with an empty POST. The storage is identified by the ID in the URL, and the example request declares the empty body with `Content-Length: 0`:

```bash
curl https://api.anthropic.com/v1/organizations/external_storage/$EXTERNAL_STORAGE_ID/activate \
    -X POST \
    -H 'Content-Length: 0' \
    -H 'anthropic-version: 2026-10-21' \
    -H 'anthropic-beta: efs-2026-10-01' \
    -H "Authorization: Bearer $ANTHROPIC_API_KEY"
```

Set `EXTERNAL_STORAGE_ID` to your storage's ID, which starts with `estrg_`, and `ANTHROPIC_API_KEY` to your key, sent here as a bearer token. Claude Platform on AWS uses a different host and SigV4 signing.